The Claude Fable 5.2 and Claude Mythos 5.2 migration guide gives step-by-step instructions for moving code onto either model. Its starting points go beyond Claude Fable 5.1: it also handles code written for Claude Mythos 5.1 and code written for Claude Opus models. Claude Fable 5.2 (`claude-fable-5-2`) is open to all customers on the Claude API, while Claude Mythos 5.2 (`claude-mythos-5-2`) requires verification through one of Anthropic's programs, such as the Cyber Verification Program.